Claude Platform on AWS splits the roles between two companies. Anthropic operates the service, which is the Claude Developer Platform, and AWS infrastructure is the path that developers use to reach it. Three AWS mechanisms come with that path. Requests are authenticated with SigV4, the AWS request-signing scheme. Access control is handled by AWS IAM. Charges are billed through AWS Marketplace. The offering should not be confused with Amazon Bedrock, where AWS itself runs the service as a partner.